**Glossary: keys and credentials in self-hosted Claude Managed Agents**

These entries apply to self-hosted Claude Managed Agents, where you run both the service (the API, the agent loop and the storage) and the sandboxes on your own infrastructure.

**Server API key.** The key that authenticates requests to your server, `cma-server`. Setup generates it. Its role matches the one that a Claude API key has with the hosted service, which is the service as Anthropic runs it.

**Inference credential.** Whatever authenticates the server's model calls to your inference provider. The term names a role, and several kinds of secret can fill it: a Claude API key, your cloud provider's credential, or the token that your model gateway accepts.

**Claude API key.** In a self-hosted deployment, one possible inference credential, held by the server for its model calls. Requests from applications to your server are authenticated by a different credential, the server API key.

**Environment key.** The credential of a worker that polls the server. It authenticates the work queue of one environment and the sessions of that environment. The admin CLI, `cma-server-admin`, creates environments together with their environment keys.

**Worker.** An `ant beta:worker` command or an SDK worker that takes work from the server and runs the agent's shell and file tools in your sandboxes. A worker has no need for the inference credential.

**Holder.** The component that keeps a credential. The server API key goes to your applications, the `ant` CLI and the admin CLI. The inference credential stays with the server. The environment key goes to polling workers.